After each remote interview, podcast producer Elias waits for the recorded files and fetches them by hand. He would like his server to list them, with links, as soon as they are ready.

Zoom's `recording.completed` event carries that information, and the webhook server example in the Zoom plugin, from Anthropic's knowledge-work-plugins repository, shows how to read it. The handler takes the `recording_files` array from `payload.object`. Each file in the array has a `file_type`, a `download_url` and an `id`.

```javascript
function handleRecordingCompleted(payload) {
  const { id, uuid, topic, recording_files } = payload.object;
  console.log(`Recording ready: ${topic}`);

  recording_files.forEach(file => {
    console.log(`- ${file.file_type}: ${file.download_url}`);
    // downloadRecording(file.download_url, file.id);
  });
}
```

As written, the loop only prints each file's type and link, since the `downloadRecording` call is commented out. For the actual downloading of recordings, the example refers to `recording-pipeline.md`, which is where Elias would look next.